**Problem set: advanced techniques for legal summarization with Claude**

**Problem 1.** A regulatory team holds a large corpus of filings and wants to use summary indexed documents, an advanced form of retrieval-augmented generation (RAG). State the two jobs given to Claude, in order.

*Solution.* Claude first generates a concise summary for each filing in the corpus. Claude then ranks the relevance of each summary to the query being asked.

**Problem 2.** The team's architect asks why this should replace their traditional RAG method. Give two reasons.

*Solution.* It is a more efficient way to rank documents for retrieval, and it consumes less context. It is therefore well suited to exploring a large collection of documents.

**Problem 3.** A second team has listed Claude's summary errors and curated a dataset for fine-tuning. Which step follows, what does it alter, and on which platform can it run?

*Solution.* The sequence is identify errors, curate a dataset, perform fine-tuning, improve iteratively, so the team has reached step three. Retraining on the curated dataset adjusts the model's weights and parameters, which helps Claude adapt to the requirements of that legal domain and summarize to the team's standards. Amazon Bedrock is currently the only route for fine-tuning Claude.

**Problem 4.** A partner wants guidance on keeping the information in Claude's output accurate and explainable. Name the resource.

*Solution.* The Citations recipe in the Claude Cookbook addresses accuracy and explainability of information: https://platform.claude.com/cookbook/misc-using-citations.